**Checking properties without visiting each one**

A home insurer that does not want to dispatch an inspector to each address can work from satellite imagery. The images are examined for branches that hang over the house, tightly packed trees close to it, and routes that would be hard for emergency services to use. Automating fire risk assessments this way relies on Claude's vision capabilities, which let images be included in Claude API messages.